**The "Content review process" example, step by step**

"Content review process" is a sample feedback loop for an Agent Skill on Claude Platform that contains no code. `STYLE_GUIDE.md` acts as the validator, and Claude does the checking by reading and comparing.

```markdown
1. Draft your content following the guidelines in STYLE_GUIDE.md
2. Review against the checklist:
   - Check terminology consistency
   - Verify examples follow the standard format
   - Confirm all required sections are present
3. If issues found:
   - Note each issue with specific section reference
   - Revise the content
   - Review the checklist again
4. Only proceed when all requirements are met
5. Finalize and save the document
```